**Saved headers are not attached to a trial verdict request**

Reopening the endpoint dialog box of Claude Enterprise Inference hooks and testing right away leaves out stored header values, because the trial reads whatever is typed in the form. Fill them in again first. Once the synthetic prompt succeeds, you learn which verdict the AI security server gave, allow or deny, so a server that denies everything is caught ahead of enforcement. You also see a single request's round-trip time over a fresh connection, handshake counted. This check is the **Test connection** control.